**Specific Google data, Limited or Trusted? An old habit says approved apps get Trusted. I'm allowing the Claude Console for Claude Models on Google Cloud (Anthropic managed).**

Keep **Trusted** for the case where neither other option is usable. It lets the app access all Google services, restricted and unrestricted, and doesn't hold it to the scopes that the Claude Console of Claude Models on Google Cloud (Anthropic managed) actually requests. Under **Access to Google data** in the Google Admin console, consider these first:

- **Specific Google data:** the app can request only the scopes you specify. Specify `openid`, `email` and `https://www.googleapis.com/auth/claude.api`.
- **Limited:** the app can access unrestricted Google services only. Choose it if your organization doesn't restrict any Google services.